**Questions and answers on the Advanced level of Anthropic's Prompt Engineering Interactive Tutorial**

*What does the Advanced level contain?*
In the GitHub repository anthropics/prompt-eng-interactive-tutorial, the Advanced level holds two chapters and is rounded off by the appendix. Chapter 8 is Avoiding Hallucinations, and Chapter 9 is Building Complex Prompts (Industry Use Cases).

*How is Chapter 9 laid out?*
It lists five parts in this order: "Complex Prompts from Scratch - Chatbot," "Complex Prompts for Legal Services," an exercise on "Complex Prompts for Financial Services," an exercise on "Complex Prompts for Coding," and "Congratulations & Next Steps."

*What should a learner be able to do after completing the course?*
The README names four abilities. One is to "build strong prompts from scratch for common use cases." The other three are mastering a good prompt's basic structure, spotting common failure modes along with the "80/20" techniques that address them, and understanding Claude's strengths and weaknesses.

*Which model were the chapters written for?*
The tutorial used Claude 3 Haiku, described in the README at the time as the smallest, fastest and cheapest of Anthropic's models. The same note ranked Claude 3 Sonnet and Claude 3 Opus above Haiku in intelligence and put Opus at the top.

*Is that model information still current?*
It reflects the period when the course was written. A notice on the README states that the tutorial was written for models that have been retired and that it is no longer maintained.